After days of testing, a developer's code-review bot on the Claude API returns comments noticeably sooner. The winning setup has four changes switched on together. A teammate who must maintain it asks which of the four are doing the work, and the developer has only the combined number.

A measured latency search, the staged comparison of many speed changes on an eval (a task set that scores the workload), includes a stage for this question. Once the results are chosen, each kept change is removed once. That gives each change's share of the improvement.

For the review bot, the developer takes the chosen setup, switches off the first change with the other three left on, measures, and restores it. The same is done for the second, third and fourth. This stage comes after the results are chosen and before the final fresh re-run.